Freelance medical writer Aoife describes figures to Claude, gets a list of keywords back, and pastes them one at a time into BioRender's search. The copying back and forth is tedious, and she would like Claude to run the search itself.

Connecting BioRender to Claude removes the middle step, because the BioRender connector lets Claude search the template library and her own files, and draft figures. As an individual Claude user, she sets it up in three steps:

1. Open BioRender in the connectors directory.
2. Connect it to Claude.
3. Follow the instructions to authenticate with her BioRender account.

Her BioRender account must be active. After that, she can describe a figure in a conversation and get template suggestions. Searching is free on all BioRender plans, and drafting a figure counts toward her BioRender AI usage.